A warehouse company keeps its inventory MCP server on a private VM and wants Claude to reach it. The developer followed the Docker Compose install for MCP tunnels on Claude Platform (research preview) with programmatic access, ran `docker compose run --rm setup`, and now wonders where the hostname and credential went.

Both are on disk. The setup component, which authenticates through Workload Identity Federation, writes the tunnel domain and tunnel token into `data/`. From the `mcp-tunnel/` directory, load the domain first, because the proxy config in `config/mcp-proxy.yaml` needs it:

```bash
export TUNNEL_DOMAIN=$(sudo cat data/tunnel-domain)
```

After writing that config, load the token and bring the stack up:

```bash
export TUNNEL_TOKEN=$(sudo cat data/tunnel-token)
docker compose up -d
```

The compose file takes `TUNNEL_TOKEN` from the host environment with no default, so repeat that export in each new shell and after a reboot.